**React Native vs Flutter for Zoom Video SDK: how does the Zoom plugin characterize them, and does it show how to join a session?**

Both are called mobile wrappers in the `build-zoom-video-sdk-app` skill of the Zoom plugin for Claude (anthropics/knowledge-work-plugins). The difference lies in the architecture label: the React Native Video SDK is described as having a helper/event architecture, while the Flutter Video SDK is described as having an event-driven architecture. Each guide comes with an example of a tokenized session join flow. For React Native it is `react-native/examples/session-join-pattern.md`, and for Flutter it is `flutter/examples/session-join-pattern.md`. The guides themselves begin at `react-native/SKILL.md` and `flutter/SKILL.md`.